Claude Tag shows model lists in two places in Slack: the direct message model selector on the Claude app's **Home** tab, and the models Claude offers when you ask to switch. Both are already filtered to the set your organization allows, so you don't need to check them against a separate policy. The selector appears when model selection is enabled for your organization, and it sets the model for new one-to-one direct message conversations. Claude Tag runs on Team and Enterprise plans only, not on individual plans or third-party deployments.